An engineer at a logistics company is setting up a second model to check the delay reasons that Claude extracts from shipment reports. Her draft prompt pastes the report, the extracted sentence, and her grading rules into one long block, and she herself has trouble seeing where one ends and the next begins.

The checking model is an LLM judge, and XML tags are the fix for its prompt. In Claude Academy's example eval for Meridian, a fictional engineering consultancy, the judge's prompt holds three things: the source report, the model's answer, and the rubric, which is the written set of rules for correct and incorrect. Each of the three goes in its own XML tags, so the judge is less likely to mix them up. She should wrap the shipment report, the extracted sentence, and her rules separately in the same way.